Mei handles the office for a commercial cleaning firm and needs to know which late payers to chase first, out of a long customer list.

For QuickBooks aging reports, which group balances by how overdue they are, the report-builder skill in Anthropic's small-business plugin names three narrowing arguments:

- a top-N cap, so only the biggest balances come back
- a minimum days-overdue threshold, which drops the current bucket entirely
- a minimum dollar threshold, which drops the long tail of small balances

They matter because an unconstrained call can overflow the tool output limit. The skill says the useful shape for a report is "the twenty largest balances at least one day overdue" and that it always fits. If Mei's employer really needs every line, the skill directs Claude to pull the detail report per customer rather than ask for the whole book at once.